The developer of a dog-walking scheduler labels each caught Claude API exception "first attempt failed" in the logs, for complete replies and streamed ones alike. The label is unreliable, because the SDK treats the two cases differently.

For an ordinary call, an error gets to your handler only after the SDK's own retries, if it made any, have failed. A branch such as Python's `except anthropic.RateLimitError` may therefore be seeing the end of several attempts.

A stream that has already started follows another rule. The API has answered with a 200 by then and reports trouble as an error event, a message inside the stream. The SDK makes no retry of that request, and the event arrives in Python as `anthropic.APIStatusError`. To continue the interrupted response, the scheduler can follow the error recovery guidance for streams. Both patterns need the latest SDK version.